**Keeping hand edits from overwriting API-managed Claude Tag settings**

An organization that sets Slack channel and workspace configuration through the Claude Tag API (a beta for Claude Enterprise organizations) usually wants those values to stay as written. People can edit the same settings in claude.ai or Slack, though, and a newer edit replaces an older one. To block the majority of those hand edits, use Claude Tag read-only mode. Some manual changes can still get through, so the mode reduces overwrites without ruling them out completely.